**I already tell my agent "verify every item." Why would a Claude Code dynamic workflow be any better at that?**

The difference is where the plan lives. Your instruction sits in a model's context window. In a Claude Code dynamic workflow, Claude writes the plan as a JavaScript orchestration script, so the plan is code. Three things follow from that. Every item gets the same treatment. Verification runs because the script says so. And a single run can coordinate dozens to hundreds of agents. For a report with many claims to check, the script can send each claim through the same verification step. The tradeoff is token use, since many subagents consume substantially more tokens than a single-agent session.